Rafael writes Kotlin in a JetBrains IDE with Claude Code's auto mode on. He remembers a warning line in the panel saying the permission checks had fallen back to requests he would be billed for, and it gave him no way to respond. He wants a say when that happens.

Claude Code 2.1.281 added one. In the VS Code and JetBrains panels, a Continue/Stop prompt now appears when auto mode falls back to billed classifier requests, meaning the classifier's review requests are charged. The prompt replaces the earlier warning line, which could not be answered. When Rafael sees it, he picks Continue or Stop. His teammates who work in VS Code get the same prompt in their panel.